**Why open claude.ai before deleting a channel by API?**

Part of a Slack channel's Claude Tag configuration never appears in API responses: its own lists of skills, plugins, and channel managers are examples. An irreversible delete request erases those lists anyway, so the channel should be reviewed in claude.ai beforehand. Bundles aren't at risk, because only their attachments to the channel are deleted and their contents stay. All of this describes channel removal in the Claude Tag API, which Claude Enterprise organizations alone can access during its beta.